**Comparison: what Juro's MCP server is said to do, and the tools it lists for Claude**

The Juro contracts listing in the Claude marketplace describes Juro's MCP server in two ways, once as activities in plain words and once as a list of seven tools. A tool here is a named operation that the server offers to Claude. The listing gives the tools by name only, so the pairings below rest on resemblance between the names and Juro's wording.

| Activity in Juro's description | Tool name that echoes it |
|---|---|
| Search contracts | `graphql-search` |
| Create contracts from approved templates | `create-contract` |
| Download documents | `download-document` |

The remaining four tools are `fetch`, `request-upload-url`, `update-smartfields` and `upload-document-version`. Juro's description also covers analysing contracts, building reports and editing documents, and the listing does not assign those activities to particular tools. All of the activities are described as happening without leaving Claude.

A third layer sits apart from both the activities and the tools: the benefits that Juro claims. According to Juro, linking its MCP server with Claude lets teams agree contracts faster. Juro also presents the connection as a way to bring "the power of the world's leading frontier AI lab" into a contract repository, and to let business colleagues work in their AI platform of choice. These are the vendor's statements about outcomes, while the activities and tool names describe the product's functions.